**Decision guide: does a version 5.x Claude model have its own system card or a shared one?**

A system card is Anthropic's detailed documentation of a Claude model. For the 5.x versions of the Opus, Sonnet and Haiku lines, the version number decides whether you read a document about one model or about two.

*If you use version 5.6:* expect a shared document. One card covers both Claude Opus 5.6 and Claude Sonnet 5.6: https://www.anthropic.com/document/claude-opus-5-6-sonnet-5-6-system-card.

*If you use version 5.5:* pick the card for your exact model, because the three models are documented separately.

- Claude Haiku 5.5: https://www.anthropic.com/document/claude-haiku-5-5-system-card
- Claude Sonnet 5.5: https://www.anthropic.com/document/claude-sonnet-5-5-system-card
- Claude Opus 5.5: https://www.anthropic.com/claude-opus-5-5-system-card

The Haiku and Sonnet addresses include a `/document/` segment, and the Opus address does not.

*If you use version 5:* Opus and Sonnet are also kept apart. Read https://www.anthropic.com/claude-opus-5-system-card for Claude Opus 5 and https://www.anthropic.com/claude-sonnet-5-system-card for Claude Sonnet 5.

The practical consequence shows up in comparisons. Weighing Claude Opus 5 against Claude Sonnet 5 takes two documents, and so does weighing Claude Opus 5.5 against Claude Sonnet 5.5. Adding Claude Haiku 5.5 to that second comparison brings in a third. The same Opus and Sonnet comparison at version 5.6 needs only one document.